Code reviews and debugging in the Claude apps use your usage limits most efficiently when the entire relevant code snippets arrive in one message. This is Anthropic's best practice for those two kinds of coding request, and it matches the general advice to group related requests in a single message. Usage limits govern how many messages you can send on your Claude plan, and message length is also among the factors that affect them.